**Checking that your skills loaded in a Claude Agent SDK session**

To verify that a `SKILL.md` file was picked up before Claude starts on the task, watch the first messages of the Claude Agent SDK stream. One of them is a system message whose subtype is `init`, and it carries an array named `skills`. Your own skill shows up there when it is user-invocable and its frontmatter has `description` or `when_to_use`, alongside Claude Code's bundled skills. The array confirms loading only. It can't tell you what Claude is permitted to invoke, because its contents stay identical whichever names you pass in the `skills` option list.